A developer maintains a booking backend for a travel site. It verifies tokens from agents on self-hosted Claude Managed Agents and rejects any token that lives longer than a set limit. Preparing to upgrade from 0.17.0, he notices a new field in test tokens and considers both requiring it and timing the limit from it.

The field is the `nbf` claim, which the new release adds for deployments coming from 0.17.0 or earlier. Its value is 15 seconds earlier than the `iat` claim. For a lifetime limit, the backend should count from `iat`. It also shouldn't insist that `nbf` be present until a rollback is off the table, because tokens from the old release carry no `nbf` claim and would fail that check.